A community theater's volunteer programmer wants to broadcast a rehearsal held in the group's Zoom-powered video app. He needs to see the current broadcast setup, edit it and change its status.

The Zoom Video SDK API calls this session live streaming. The Zoom plugin's Video SDK API reference shows three operations under the session:

```
GET   /videosdk/sessions/{sessionId}/livestream
PATCH /videosdk/sessions/{sessionId}/livestream
PATCH /videosdk/sessions/{sessionId}/livestream/status
```

GET on `livestream` returns the live stream details and has the operation ID `getLiveStreamDetails`. PATCH on the same path updates the live stream (`sessionLiveStreamUpdate`). The livestream status has its own longer path, also reached with PATCH (`sessionLiveStreamStatusUpdate`).

Since both updates use PATCH, the path decides which one runs. The volunteer reads the details first, edits the stream on `/livestream`, and sends status changes to `/livestream/status`.